A study group of four has collected several old finals written by their torts professor. With limited review time left, they want to know which topics she weights heavily and what kinds of fact patterns she tends to reuse.

The exam-forecast skill in the Law Student plugin, listed in the Claude marketplace, analyzes past exams from the same professor to surface patterns. The listing names four: subject weighting, recurring issue-spot traps, favored hypo types (the hypothetical scenarios a professor likes to pose) and the policy-vs-doctrine mix. The skill also forecasts likely emphases. The analysis is described for exams from the same professor, so the group's stack of her old finals is the input that fits. What comes back is a forecast, which the group can use when dividing review time among topics.